**Q: My business runs on Jobber. Is there a way to let Claude work with what's in my account?**

Yes. Jobber is available as a plugin in the Claude marketplace, listed at claude.com/marketplace/plugins/jobber. Its purpose is to bring your Jobber business context into Claude, so that Claude can draw on the records in your Jobber account when you ask it something. The listing sums this up in its tagline: "Get answers and take action with context from your Jobber account." The tagline names two kinds of use: asking questions about your business and acting on it. The listing page has an "Add to Claude" button.